**Questions and answers on deploying and securing MCP servers**

The answers below follow the MCP server best practices reference in the mcp-builder skill, which Anthropic publishes in its anthropics/skills GitHub repository.

*How do the two recommended transports differ at a glance?*
The reference's transport selection table rates each way of connecting server and client on four criteria. The stdio transport is for local deployment with a single client; its complexity is low and it is not real-time. Streamable HTTP is for remote deployment with multiple clients; its complexity is medium and it is real-time.

*Where should an API key be kept?*
It belongs in an environment variable and should never be placed in code. The server should validate its keys on startup and give clear error messages when authentication fails.

*What does the reference ask of a server that uses OAuth?*
The version it names is OAuth 2.1, used securely and with certificates from recognized authorities. The server should validate an access token before it processes the request, and it should accept a token only if that token was specifically intended for this server.

*Which input checks are listed?*
Five practices appear under input validation. A server sanitizes file paths so that directory traversal is prevented. It validates URLs and external identifiers. It checks the sizes and ranges of parameters. It prevents command injection in system calls. Finally, it applies schema validation to all inputs, for which the reference names Pydantic and Zod.